A developer maintaining a newsletter-drafting tool changes the model name from Claude Opus 4.8 to Claude Opus 5.6 and leaves the rest of the request alone. She never configured how many tokens Claude should spend, and wonders what setting she now gets.

That setting is the effort parameter, `output_config.effort` in the Messages API, and its default depends on the model. Four models fall back to `medium`: Claude Opus 5.6, Claude Opus 5.5, Claude Sonnet 5.6 and Claude Haiku 5.5. All other models that support effort fall back to `high`. Her swap therefore moved the tool from `high` to `medium`.

Writing out a model's default changes nothing: on Claude Opus 5.6, passing `output_config={"effort": "medium"}` in the Python SDK behaves exactly like omitting the parameter. To run Claude Opus 5.6 at `high`, she has to request that level explicitly.